**A 400 error that names a server tool after you returned client results**

If the Claude API answers a tool-results request with a 400 error mentioning a server tool by name, look at the end of the user message. The likely setup is an assistant turn that called client tools plus a server tool still awaiting its result block, answered with text appended after the results. That text closes the turn prematurely, and when Claude called the server tool directly, the request fails. Remove the trailing `text` and send only `tool_result` blocks.